For a Go module that will send requests to Claude Models on Google Cloud (Anthropic managed), the first step is to add the Google Cloud package, whose path sits under `v2` of the Anthropic Go SDK:

```bash
go get github.com/anthropics/anthropic-sdk-go/v2/googlecloud
```

With that package in place, Go code gets a client that handles Google credentials and base URL construction by calling `googlecloud.NewClient()`. Keep in mind that this client is a beta release.